Finding out who asked for a given directory connector takes a call to `GET /v1/organizations/connector_requests/{directory_connector_id}/requesters`, which the Claude API answers with one entry for each request, newest at the top. Dropping `/requesters` from that path retrieves the organization's Connector Request for the connector, and `GET /v1/organizations/connector_requests` lists the organization's requests, starting from the most recently requested. The beta Organization reference calls these List Connector Request Requesters, Get Connector Request and List Connector Requests.